Before a pull request (PR) goes through re-review, a reviewer may need to know whether the author genuinely addressed the comments from the earlier round. The DataHub Skills plugin for Claude includes an agent for that verification, one that fetches the review comments and sorts them into classes by type. The agent is named `comment-resolution-checker`.